**What `Read` deny rules in Claude Code leave open**

`Read` deny rules, such as `Read(./.env)` or `Read(./secrets/**)` in the `permissions.deny` list of Claude Code managed settings, are not a complete barrier on their own. Programs such as scripts and MCP (Model Context Protocol) servers can still open the files those rules name. For the MCP part of this gap, an administrator can set a managed MCP allowlist, which limits the MCP servers that developers can run.